A bootcamp graduate wants to watch Claude Code build a small to-do backend from start to finish without stepping in, and he is looking for a first command to copy.

The quick start in the Ralph Loop plugin's README gives one:

```bash
/ralph-loop "Build a REST API for todos. Requirements: CRUD operations, input validation, tests. Output <promise>COMPLETE</promise> when done." --completion-promise "COMPLETE" --max-iterations 50
```

The prompt tells Claude to output `<promise>COMPLETE</promise>` when done. The `--completion-promise "COMPLETE"` option names that phrase as the completion signal, and `--max-iterations 50` stops the loop after 50 iterations.

According to the README, Claude will implement the API iteratively, run the tests and see failures, fix bugs based on the test output, and iterate until all requirements are met. It outputs the completion promise when the work is done.